**The `agent-proxy` account**

`agent-proxy` is the non-root Linux account that runs the self-hosted Agent Proxy (public beta) for Claude Code runners. It has no `sudo` and no group that gives root. Its primary group shares its name and contains that account alone, and its home folder has mode 700. On a Debian or Ubuntu VM, run these from your own login:

```bash
sudo useradd --system --user-group --create-home --home-dir /var/lib/agent-proxy --shell /usr/sbin/nologin agent-proxy
sudo chmod 700 /var/lib/agent-proxy
```